Some legal teams want to start NDA triage in Claude Cowork while an admin who manages plugins has not yet made the relevant one available. They can proceed anyway. A prompt asking Claude to mark each playbook criterion, route passing NDAs for signature and list only the exceptions runs on its own, using the playbook and standard template in the working folder. The step they can skip is adding the Commercial Legal plugin, which ships the /review skill.